**Grounds on which Anthropic may reject a government request**

Anthropic's policy for handling governmental requests for user information names two qualities that can lead to rejection: a request may be refused if it is overly broad, and it may be refused if it is vague. The policy says that Anthropic may reject such requests, not that it always will. This sits alongside Anthropic's practice of evaluating each request for legal validity.